Katana Cloud Inventory, inventory management software for product businesses, has a listing in the Claude marketplace's plugins section that names ten tools. In the order listed, they are `analytics-query`, `analytics-tables`, `api-read`, `api-write`, `get-endpoint`, `get-guide`, `list-endpoints`, `report-feedback`, `search-endpoints` and `search-help-center`. The listing gives these names under a heading that reads "Tools."